**Worked example: a PR review as a sequential workflow command**

The advanced-workflows.md reference in the command-development skill (part of the plugin-dev plugin in Anthropic's claude-plugins-official repository) illustrates the sequential workflow pattern with a Claude Code slash command for reviewing a pull request. A sequential workflow command guides a user through a process with several steps.

The command opens like this:

```markdown
---
description: Complete PR review workflow
argument-hint: [pr-number]
allowed-tools: Bash(gh:*), Read, Grep
---

# PR Review Workflow for #$1

## Step 1: Fetch PR Details
!`gh pr view $1 --json title,body,author,files`

## Step 2: Review Files
Files changed: !`gh pr diff $1 --name-only`
```

Here `$1` is the positional argument holding the PR number, and an exclamation mark before a backticked command marks inline Bash execution. Step 1 fetches the PR details. In step 2 each changed file is checked for code quality, for the existence of tests, and for documentation. Step 3 pulls in one more piece of context:

```markdown
## Step 3: Run Checks
Test status: !`gh pr checks $1`
```

That step verifies that all tests pass, that there are no merge conflicts, and that CI/CD succeeded. Step 4 provides feedback, summarizing issues found (critical or minor), suggestions for improvement, and an approval recommendation. The command then asks the user to pick one of three options: approve the PR, request changes, or leave comments only.

The reference lists four key features for this pattern, and the example shows each of them. The steps are numbered for clarity, the three `gh` calls use Bash execution for context, the closing question is a decision point for user input, and its options suggest the next action.